**Leave the tab inventory off failed browser calls**

Code that attaches a tab inventory to every reply breaks on the first failed action. With the browser use tool (`browser_toolset_20260801`), the Claude API refuses a `browser_state` block on any result marked `is_error: true`. A failure is reported with explanatory text, the `toolset_name` value `browser`, and the error flag, as shown here:

```json
{
  "type": "tool_result",
  "tool_use_id": "toolu_01D7FLrfh4GYq7yT1ULFeyMV",
  "toolset_name": "browser",
  "is_error": true,
  "content": "Error: ref_3 is stale or not found on the current page. Re-read the page to get fresh references."
}
```